Two file changes in Claude Code can be governed by different controls depending on how Claude makes them. When Claude uses a shell command like `sed`, the command runs inside the Bash sandbox by default, under the limits the operating system applies. When Claude works without a shell, Claude Code performs the operation itself, and permission rules plus the permission mode determine which files are readable or changeable. That second path belongs to built-in tools such as Read, Edit, and Write, which the sandbox doesn't limit.